Someone tags `@Claude` in Slack with a task that calls for a working session, or a scheduled routine fires. An isolated sandbox is then built for that thread, and Claude works through the task using the channel's access, updating its task checklist in place along the way. The outcome, whether an answer, doc, chart, or pull request, is posted to the thread, after which things go quiet. This sequence is Claude Tag's five-step loop, and it is identical in every channel.